The web fetch tool (`web_fetch`) retrieves the full content of webpages and PDF documents for Claude, and its setup depends on which Claude Platform product is in use. With the Messages API, a developer adds a `web_fetch` entry to the request's `tools`, and that entry holds settings such as `max_uses`, domain lists, `citations` and `max_content_tokens`. With Managed Agents, web fetch belongs to the agent toolset and is on by default once the toolset has been added.

A Messages API entry looks like this:

```json
{"type": "web_fetch_20250910", "name": "web_fetch", "max_uses": 5, "citations": {"enabled": true}}
```